Under **Your own server certificate**, a certificate option for Claude Enterprise MCP tunnels, both certificate dates are set by you: the server certificate's and that of its certificate authority (CA). Skip the check of the stack's daily renewal, because it doesn't apply here. You renew the server certificate and replace its CA yourself before each expires. All `kubectl apply` installs use this option.